Free cash flow can be divided by two different figures in a comparable company analysis, and each division has its own name. Dividing it by operating cash flow gives FCF Conversion (`FCF Conversion = FCF / Operating Cash Flow`). Dividing it by revenue gives FCF Margin instead (`FCF Margin = Free Cash Flow / Revenue`). Both ratios are defined this way in the formula reference of comps-analysis, a skill in the market-researcher plugin of Anthropic's financial-services GitHub repository.